When an MCP server needs to run on a person's own computer and work with Claude Desktop, it can be bundled into a file with the `.mcpb` extension, which a member then installs in the app. The name for this packaged local server is a desktop extension. Someone who receives an `.mcpb` file for Claude Desktop is holding one, and once installed it can work with files and tools on that machine.